**Q: Is Claude Design worth using for back-office stuff, or is it really meant for customer-facing screens?**

Claude Design works well for internal tools, such as admin panels and moderation queues. People can click through the prototype and see whether the steps work before the screens are polished, so you can check the workflow early.

A prompt for this kind of tool might read:

"Design an admin panel for managing user accounts: a searchable table with filters for plan type and status, and a detail drawer that shows account history and lets you modify permissions."

Share the result with the people who would use the tool, and have them try the steps in the prototype.